**Running Claude's tool loop to the end in C#**

To let Claude call your tools and receive only the concluding message in C#, pass two things to the beta tool runner: the request settings as a `MessageCreateParams`, followed by a separate list of tools. The Anthropic C# SDK method that accepts them is `client.Beta.Messages.ToolRunner`, and `RunUntilDoneAsync()` delivers the result. In this sample, `client` is an `AnthropicClient` and `getWeatherTool` already exists.

```csharp
var runner = client.Beta.Messages.ToolRunner(
    new MessageCreateParams
    {
        Model = Model.ClaudeOpus5_6,
        MaxTokens = 1024,
        Messages = [new BetaUserMessageParam { Content = "What's the weather like in Paris?" }],
    },
    [getWeatherTool]
);
var finalMessage = await runner.RunUntilDoneAsync();
```